Six weeks into the term, a high school history teacher has plenty of records and no clear picture. Quiz results are in one file, absences in another, and his thoughts on who works well together in a third. He wants to know what it all says about his class before he plans another lesson.

Claude for Teachers shows this situation in the workflow called "Understand My Classroom, Build Tomorrow", where a high school teacher works from class data he already has. The history teacher can follow the same steps. He collects scores, attendance and grouping notes into one folder and hands that folder to Claude. Claude uses it to build an understanding of the classroom and then plans differentiated lessons, with work suited to each group of students. Claude for Teachers is free for verified US K-12 educators.